**Q: I'm stuck in a loop. I add Microsoft 365 in Claude, sign in with my work account, and Microsoft asks me to verify again or sends me back to the login page. Am I doing something wrong?**

Possibly nothing on your end. When Microsoft keeps asking you to verify or returns you to sign-in while you connect a work or school account to Claude's Microsoft 365 connector, a Conditional Access policy may be blocking the connection. Take this one to your Microsoft Entra admin: describe the repeated verification or sign-in loop, and ask them to look into whether Conditional Access is blocking the connection.